While laying out three leveled worksheets on local government, a fifth-grade teacher puts a box of key terms only on the version for struggling students. She then wonders whether to add possible conclusions to it. The social studies reference of Anthropic's `k12-lesson-differentiation` skill points the other way on both choices. Word banks are for discipline-specific vocabulary, not for choosing the argument or answer, so conclusions stay out of the box and the reasoning stays with the student. Word banks also appear on all tiers by default under rule R8, which makes vocabulary a UDL default across tiers, and they should not be restricted to the Below tier. Her Below, At and Above worksheets would each carry the vocabulary box.